Linking accounts by email address is something an authentication library should do in a Sign in with Claude (beta) integration only if it follows every rule of the account-linking step. A loose match could let your user into another person's account. Among the rules: lowercase only the letters A to Z in both addresses, without a built-in case function, and then require the whole addresses to be identical. Dots stay, and so does anything after a `+`. If the addresses differ, leave that account unchanged.